**`lti_launch_initiated` and `lti_launch_success` (Compliance API)**

`lti_launch_initiated` and `lti_launch_success` are the two activity types that the Compliance API feed, GET `/v1/compliance/activities`, uses for LTI launches. The first, returned as an `LtiLaunchInitiated` object, records that an LTI launch was initiated. The second, returned as an `LtiLaunchSuccess` object, records that an LTI launch completed successfully. Both have a required `actor` and optional `id` and `created_at` fields.